`/v1/messages` is the Claude Messages API endpoint, and its standard calls for generating Claude responses are eligible for HIPAA readiness and for both zero data retention arrangements: Legacy ZDR and Enterprise Frontier Safeguards ZDR (EFS ZDR, in beta). That eligibility does not extend to everything the endpoint accepts. The code execution tool (`code_execution`) and message threads (`thread`) are eligible for neither ZDR nor HIPAA readiness. Context editing, requested through `context_management`, is ZDR eligible but not HIPAA eligible.